**QA checklist: which screens, in what order?**

*I'm the tester, not the developer. I need to verify sign-up with Claude from our connector on the test server. What should I see, and is there cleanup?*

For this beta flow, signing in with the test Claude account should bring up Claude's approval page. After you approve, expect the product's sign-up steps, if it has any, and then its permission screen, where you allow Claude access. Confirm that the privacy policy and terms appeared before the account was created.

Allowing access should return you to Claude with the connector connected. For cleanup, remove the custom connector that you added to Claude for the test server.